**Which bootstrap values carry over to the next Claude Desktop launch**

Suppose an organization's bootstrap server, which returns each user's Claude Desktop configuration as JSON, sets the two telemetry switches `disableEssentialTelemetry` and `disableNonessentialTelemetry`. Both carry over to the next launch, before a new response is applied. The same holds for `deploymentDisplayName`, `deploymentOrganizationUuid`, `quickEntryDefaultShortcut`, `modelCatalogUrl`, `microsoftAuthBroker`, and `disableDeploymentModeChooser` when the response includes them, and for some restrictions it turns on, such as `isLocalDevMcpEnabled` at `false`. What carries them is the small record of the last applied response that each device keeps until the user signs out.